An online shop generates product descriptions with Claude Fable 5.2 in PHP. Its developer wrote a loop that notices a declined request, swaps the model name and sends everything a second time. She would like to delete that loop.

Server-side refusal fallbacks, a beta feature of the Claude API, move that retry onto the server where the provider supports it. In the Anthropic PHP SDK the request goes through `$client->beta->messages->create()` and gains two named arguments. `fallbacks` is a list of arrays, each with a `model` key. `betas` carries the beta header `server-side-fallback-2026-07-01`.

```php
$message = $client->beta->messages->create(
    model: 'claude-fable-5-2',
    maxTokens: 16000,
    messages: [['role' => 'user', 'content' => $productNotes]],
    fallbacks: [['model' => 'claude-opus-4-8']],
    betas: ['server-side-fallback-2026-07-01'],
);
```

Code that currently calls `$client->messages->create()` needs to switch to the beta call for this.